If a plugin sits in an organization's library on claude.ai but Claude Tag isn't using it in Slack, the library step has only made it available. Activation happens where someone adds it: for all of Slack, in a bundle, on a workspace or channel, with a connector, or at a member's request. Plugins come from Anthropic, which covers common tools and processes, or from the organization's own skills repository. An organization that wants Claude to have its skills everywhere packages them as a plugin.